Token-to-word conversion for Claude models varies with the tokenizer, the component that turns text into tokens. The current tokenizer, which arrived with Claude Opus 4.7, fits roughly 555k words, or 2.5M Unicode characters, into 1M tokens. Models from before it fit more, about 750k words, into the same 1M tokens. A further rule of thumb puts 200k tokens at roughly 150k words. All of these figures are approximations.